**`--setting-sources` and background sessions (Claude Code v2.1.281)**

`--setting-sources` restricts which settings sources Claude Code loads. In v2.1.281 that restriction began carrying over to spawned sessions in two situations: a session you move to the background with `←` or `/bg`, and sessions you dispatch from agent view, the research-preview screen opened with `claude agents`. Before v2.1.281 the restriction was not inherited, and the spawned session loaded every settings source.